**`usage.iterations` shows up on every response. Is it compacting every turn?**

*Q: Uh oh. I enabled the compaction beta on the Claude Messages API and now each response has an `iterations` array, even for short chats. Does its presence mean a summary was made?*

A: The array alone tells you nothing about that. Once the `compact-2026-01-12` beta is enabled, `usage.iterations` is included in all responses, whether or not threshold compaction ran. The signal is an entry with `"type": "compaction"`, which is present only when that particular request triggered a new compaction. Later requests that merely carry an earlier `compaction` block back to the API re-apply the summary without any further compaction cost. For those requests, the top-level `usage.input_tokens` and `usage.output_tokens` are still accurate.